**Our Content Security Policy is blocking the Zoom SDK. I assume that once I allow the script path in the CSP I'm finished. Is that right?**

No, scripts are only one of five kinds of path. The web troubleshooting guide in the virtual-agent skill of the Zoom plugin, a partner-built Claude plugin in Anthropic's knowledge-work-plugins repository, says to add CSP directives for the script, connect, media, font and image paths that the Zoom SDK requires.

Adding the directives is also not the last step. The guide has you re-test afterward with the browser console open, watching for wasm (WebAssembly) or websocket policy errors.